The Calendar category of Zoom's classic OAuth scopes contains four scopes, as listed in the Zoom plugin of Anthropic's knowledge-work-plugins repository. `calendar:read` and `calendar:read:admin` are both described as "View calendar", while `calendar:write` and `calendar:write:admin` are both described as "Manage calendar". Within each pair, the scope ending in `:admin` has the same set of associated APIs as the one without that suffix.